An operations analyst leaves long jobs running in Cowork cloud sessions and had written a script that approved permission prompts for her. After upgrading, she sees some shell commands waiting for an answer.

Claude Code 2.1.299 explains it. In Cowork cloud sessions running in auto mode, a `PermissionRequest` hook can no longer approve shell commands or subagents. Those prompts wait or are denied, so she cannot rely on her hook to clear them.

The same release changed what happens outside auto mode with Claude in Chrome. In a Cowork cloud session, when the safety classifier flags an action on an approved site, the user is now asked instead of the action being refused. The exception is when managed settings apply. For the analyst, this means a flagged browser action on a site she approved may now come to her as a question.